The business-context-account-mapping skill belongs to Business Context Skills - Automations.app, a plugin in the Claude marketplace. Its listing describes its job as building a safe mapping across five kinds of item: businesses, client workspaces, source accounts, properties and permitted reporting groups. It is one of the plugin's 12 skills.